**Q: I'm new to Zoom development and keep seeing two kinds of OAuth app mentioned. My understanding is that the server-to-server kind never shows users a consent screen. Have I got that right?**

A: Yes. The Token + Scope Playbook in the partner-built Zoom plugin (in Anthropic's knowledge-work-plugins repository) separates two Zoom OAuth app types. Server-to-Server OAuth, abbreviated S2S OAuth, is meant for backend automation and has no user consent screen. User OAuth, which the playbook labels "authorization_code / PKCE", is meant for per-user actions and does involve user consent.

Telling the two apart is the playbook's first diagnostic step when a Zoom REST API call fails with a token or scope error, so find out which type your app is before checking anything else.